A product counsel in Boston wants a steady stream of official European news on data protection guidance and on digital platform and AI rules, and would rather not register for an API key to get it.

Two entries in the reg-feed-watcher source catalog, part of Anthropic's claude-for-legal regulatory-legal plugin, fit. Both are primary sources, meaning the regulator itself, and neither needs authentication (URLs verified as of May 2026).

EDPB News, at `https://www.edpb.europa.eu/news/news_en`, offers two RSS feeds covering guidelines, opinions, enforcement summaries and binding decisions.

The European Commission Press Corner, at `https://ec.europa.eu/commission/presscorner/`, is available by RSS and email. It covers press releases, speeches and Q&As on the DSA, the DMA and AI Act implementing acts. She subscribes at `ec.europa.eu/commission/presscorner/login/en`, and if the full stream is too broad, the Press Corner has narrower sub-feeds by topic.